# Catalog Owner and Organization Admin: Who Controls What in a Claude Code Marketplace

A Claude Code plugin marketplace is a catalog file, `marketplace.json`, that users add with `/plugin marketplace add` and then install plugins from. Two roles shape what those users experience. The owner writes the catalog's entries. The admin controls managed settings, the configuration an organization applies across its machines. Several behaviors that owners expect to configure in the catalog sit with the admin or the user.

Restricting installs is the first example. An owner cannot use `marketplace.json` to stop people from installing plugins found elsewhere, because the allowlist of marketplaces is a managed setting called `strictKnownMarketplaces`.

Automatic installation follows the same pattern. Nothing in a plugin's entry installs or enables that plugin unless the user asks for it. When a whole fleet of machines needs the plugin, the admin uses `enabledPlugins` in managed settings.

Auto-update has two possible switches, and neither lives in the catalog. An individual user can turn it on under **Marketplaces** in `/plugin`, or an admin can set `autoUpdate` in managed settings.

Plugin suggestions need both roles. The owner adds a `relevance` block to an entry, listing the signals that identify a matching project, so that Claude Code can suggest the plugin there. The suggestions reach users only when an admin lists the marketplace in `pluginSuggestionMarketplaces`.

| Goal | Who acts | Setting or place |
| :- | :- | :- |
| Limit allowed marketplaces | Admin | `strictKnownMarketplaces` |
| Install or enable without asking | Admin | `enabledPlugins` |
| Auto-update | User or admin | **Marketplaces** in `/plugin`, or `autoUpdate` |
| Suggest a plugin for a project | Owner and admin | `relevance` and `pluginSuggestionMarketplaces` |